**Q: What setting do I need before Claude can give me back an extended spreadsheet with live formulas?**

File creation. Check that it is enabled in Claude's settings before you start, because it is what allows Claude to produce an extended version of your spreadsheet with working formulas. For the task of understanding and extending an inherited spreadsheet, it is a requirement, along with uploading the file itself so that Claude can read the formulas and trace cell references. Extended Thinking is a separate option and is optional for this kind of work, so turning it on does not replace enabling file creation.